For work on shipments in AfterShip data, Claude can draw on `list_shipments` and `get_shipment`, together with `update_shipment`, `retrack_shipment`, and `mark_shipment_status`. The same tool list also contains `get_field_options` and `list_tracking_filter_options`. All seven are among the 22 tools of AfterShip Post-Purchase, the Claude marketplace plugin for handling shipment and returns operations through chat.